**One container or VM per desktop session**

Picture two separate places. One is a minimal-privilege container or VM dedicated to a single session, carrying just the task's applications, without credentials and without mounts from the host. The other is wherever your API-calling code runs, which must not be inside the first. This split is desktop isolation, the first safety step for the Claude SDK computer toolset (beta in Python and TypeScript), and it should be in place before a driver touches any machine that isn't disposable.